Amazon Bedrock setup of zero data retention (ZDR) for a company's end customers depends on each AWS account's state. AWS might have turned ZDR on for some accounts, and the Anthropic account team can say which. Those need no opt-in: the company checks end-customer eligibility, moves all other traffic to an account without ZDR, then checks the models and sets the retention mode. Other accounts start by requesting access in AWS, even if already linked in the Verification Portal. Terms needn't be accepted again if the portal shows the version already accepted.